The Code with Claude session "AI with Claude on AWS: From Code to Orchestration" stated its intended outcome in its own description: participants would leave with "a working, team-tuned agentic dev environment on Bedrock," meaning Amazon Bedrock. The session was planned to run for 45 minutes, with Claude Code as the tool that participants set up on Bedrock.